So that users land back where they left off, a slide-deck generator packs the whole editor session, about 5,000 characters, into the value that travels through the approval flow. Its hashed challenge also ends in `=`.

Claude Platform OAuth (beta) sets limits for the pushed authorization request (PAR). `state` is a random, single-use value of up to 2,048 characters, so the session data belongs elsewhere. `redirect_uri` has the same 2,048-character limit and must exactly match a registered URI. The `code_verifier` is 43 to 128 characters, and `code_challenge` is `BASE64URL(SHA256(code_verifier))` without padding. In Python:

```python
import base64, hashlib, secrets

state = secrets.token_urlsafe(32)
code_verifier = secrets.token_urlsafe(64)  # 86 characters
digest = hashlib.sha256(code_verifier.encode()).digest()
code_challenge = base64.urlsafe_b64encode(digest).rstrip(b"=").decode()
```